# Configuration review: API keys in a shared Claude Code cloud environment

An Owner on a Team plan proposed this setup for an Anthropic-hosted environment shared with the organization.

Environment variables:

```text
NODE_ENV=development
EXAMPLE_API_KEY=<the real key>
```

Setup script line:

```bash
curl -H "Authorization: Bearer $EXAMPLE_API_KEY" https://api.example.com
```

Planned network secret: a token listed for `registry.npmjs.org`.

**Comment 1: remove the key from the variables.** Members' sessions read a shared environment's variables, so secrets don't belong there. Edit the environment on the **Cloud environments** page in admin settings and add the key as a network secret, listing `api.example.com`. The key then stays outside the session's VM.

**Comment 2: know who gets the key's access.** Anthropic's agent proxy attaches the secret to requests whose host matches one listed on it, and it does so for the environment's sessions regardless of who started them. In a shared environment, that means any member's session. A session can also read the key if the API echoes it, so scope it narrowly.

**Comment 3: fix the setup script.** A setup script's request carries the secret when `with-network-secrets` comes before the command:

```bash
with-network-secrets curl https://api.example.com
```

**Comment 4: drop the registry secret.** It would never be sent. The proxy doesn't attach secrets to requests for the public package registries `registry.npmjs.org`, `jsr.io`, `npm.jsr.io`, `pypi.org`, `files.pythonhosted.org`, `index.crates.io` and `proxy.golang.org`, or for the Anthropic API at `api.anthropic.com`.

Revised variables:

```text
NODE_ENV=development
```